Files, email and scheduling are each handled by a separate Google plugin in the Claude Marketplace. For drafting a reply, summarizing a thread or searching an inbox through Claude, the plugin is Gmail. Managing a schedule and coordinating meetings falls to Google Calendar. When the job is searching for a file, reading it or uploading one, the plugin to add is Google Drive.